**Q: Our study tests a medical device, not a drug. Does the safety plan from the clinical-trial-protocol skill in Anthropic's life-sciences repository include anything specific to devices?**

It does. For device trials, the skill's safety analyses (subsection 9.4.4 of the protocol) add a category called device-related complications, with four items:

- device malfunctions, reported by frequency and type
- device-related infections
- the need for device removal or revision
- a comparison with predicate device rates

The last item is conditional. A predicate device is an existing device used as the point of reference, and the skill calls for the comparison only if rates for that device are available.